**What IP allowlisting does for Claude Enterprise**

IP allowlisting is a Claude feature, limited to Enterprise plans, that gives administrators control over which IP addresses can access Claude through their organization. With it in place, requests can be made only from approved network locations. It serves as an additional layer of security for the organization. One exception applies: artifacts shared outside the organization aren't limited by the allowlist.